Updating a Claude skill (written instructions that Claude opens when a job matches them) with the changes Claude suggested takes one more message in the same chat:

```
Make those changes to the skill. Then show me the instructions.
```

Read the instructions again once Claude shows them, and tell Claude about anything you would still make better. If Claude can't change the skill itself, ask it for a step-by-step guide.